**Code review: an agent loop using extended thinking on Claude Opus 4.5**

The change under review calls `claude-opus-4-5-20251101` through the Claude API with extended thinking, which reserves a fixed reasoning budget through `budget_tokens`. The author summarized the loop's behavior as follows.

```text
turn 1:       budget_tokens = 2000, tool_choice = any
later turns:  budget_tokens = 8000
history:      thinking blocks stripped from the assistant turn in progress
```

**Comment 1, `tool_choice`.** The first call will fail. A value of `any`, like a named tool, forces tool use, and the API returns a 400 `invalid_request_error`: "Thinking may not be enabled when tool_choice forces tool use." Please use `auto` here. The other permitted value is `none`.

**Comment 2, stripping thinking blocks.** This bug is harder to notice because nothing fails. When the assistant turn in progress no longer opens with a thinking block, the API handles the request with thinking switched off and reports no error. Ending a request with a prefill has the same result. Send the turn back whole so that its thinking block comes first.

**Comment 3, the changing budget.** Going from 2000 to 8000 alters the cached prompt, because the budget value is part of it. Cached messages will miss and cache hits will drop to zero. Pick a single value and hold it for the entire conversation.

**Comment 4, depth.** The budget is the right control for thinking depth, so choose it up front. On Claude Opus 4.5, effort also matters: it shapes the whole response and works alongside the budget.